**Q: I chose quick setup in the law-student plugin. I assume I'm locked into it unless I reinstall?**

No reinstall is needed. The `law-student` plugin in Anthropic's anthropics/claude-for-legal repository lets you move from the quick setup to the full interview whenever you like, by running its `cold-start-interview` skill with the `--full` flag:

```
/law-student:cold-start-interview --full
```

If only one part of your profile needs another pass, you don't have to sit through the whole interview. Use `--redo` followed by the part you want to repeat:

```
/law-student:cold-start-interview --redo <section>
```

The skill has Claude mention `--full` in the opening preamble, before you choose, and mention both commands in the closing message of the quick start path.